Enterprise Frontier Safeguards (beta) applicants describe their Claude footprint to Anthropic with input from three teams. Cloud admins list IDs of other Claude organizations, AWS accounts, Google Cloud projects (as project numbers) and Azure subscriptions that use Claude. Product reports whether people outside the company use something built on Claude, whether they can prompt the model, and a product link with a short description. Security names a contact reachable 24/7, and on Claude Platform that contact must be on the company's email domain.